`ReviewWritesCasesNamingTheKey` and `ReviewCreatesSummariesAndNotices` are the two write statements on the review role in the Enterprise Frontier Safeguards (EFS) template for a customer-held Amazon S3 bucket on Claude Platform. Both require SSE-KMS (server-side encryption with AWS KMS) and the ARN of the stack's KMS key. The second, which covers `review-summaries/` and `review-notices/`, adds the condition below, so those writes must carry `If-None-Match`. The first, for `review-cases/`, has no such condition.

```yaml
"Null":
  s3:if-none-match: "false"
```